**My connection dropped during a long Managed Agents workflow. Will the stream catch me up when I reconnect, or is there a list-runs call?**

Neither. A new stream connection in Claude Managed Agents (beta) carries only events emitted after it opened, and no endpoint lists workflow runs, the background executions of the agent's multi-agent programs.

Reconstruct the state from the session's past events. List them with a `types` filter that has one entry for each event type you need, such as `workflow_run.created` and `workflow_run.status_ended`. In curl the filter is written `types[]`. The list is paginated: take `next_page` from each response and send it as `page` in the following request, stopping when `next_page` is `null` (`None` in Python) or absent.